"Do I have to remind it about security every single time?" A bootcamp instructor hears this from a student who keeps pasting the same paragraph of safety rules at the top of each request to Claude Code.

With the Semgrep plugin for Claude Code, that guidance arrives automatically. The plugin injects secure coding defaults at two points: at session start, and with each prompt. The aim is that Claude follows security best practices by default. Since the defaults accompany every prompt, the student's twentieth request of the afternoon carries secure coding guidance just as the first did.

The instructor shows the setup, which the student runs after installing the plugin:

```
/semgrep-plugin:setup_semgrep_plugin
```

That command configures Semgrep and authenticates the account. No additional commands are needed for day-to-day use.